**Q: I'm fairly new to Windows programming and I'm building a small recorder with the Zoom Meeting SDK. What should `main()` look like for local recording, and how does the app notice that MP4 conversion has begun?**

The local-recording guide in the partner-built Zoom plugin (Anthropic's knowledge-work-plugins repository) has a complete example. It calls `LoadConfig()` and `InitSDK()`, then runs a standard Windows message loop. On each pass it looks for `zTscoder.exe`, the process Zoom uses to convert a recording to MP4, and sets `encoderHasStarted` when it finds it. `IsProcessRunning` is a helper that the guide defines; it scans running processes by name.

```cpp
LoadConfig();
InitSDK();

MSG msg;
const std::wstring encoderProcess = L"zTscoder.exe";

while (!g_exit && GetMessage(&msg, nullptr, 0, 0) != 0) {
    TranslateMessage(&msg);
    DispatchMessage(&msg);

    if (IsProcessRunning(encoderProcess)) {
        encoderHasStarted = true;
    }
}
```